**I set `"downsize"` explicitly so Claude would shrink a 9,000 px panorama. Shouldn't that make it acceptable?**

It won't. In a Claude Messages request, the `oversized_image` key of an image block's `transformations` field chooses between automatic resizing (`"downsize"`) and rejection (`"error"`), and that is all it governs. The hard limits are separate rejections: 8,000 px on the longest side, plus a stricter per-image limit on many-image requests. Neither value gets an image past them, so shrink the panorama yourself before sending it.

The setting's narrow scope applies to other processing too. Padding, which never discards content, continues as usual, and so do format conversion and orientation correction, even for an image marked `"error"`.